**A short list of exclusions instead of a long list of permissions**

When just one or two tools of a Model Context Protocol (MCP) server are unwanted, listing every wanted tool is unnecessary. Claude Managed Agents (beta) enables a server's tools by default, so you only write down the exceptions:

```json
{
  "type": "mcp_toolset",
  "mcp_server_name": "github",
  "configs": [
    { "name": "delete_repository", "enabled": false }
  ]
}
```

Each tool not mentioned keeps working. The recipe is to omit `default_config` from the `mcp_toolset` and put `enabled: false` on individual `configs` entries.